**`validate_archive(archive=...)` in the Python SDK**

`client.organization.plugin_marketplaces.validate_archive()` uploads a zipped marketplace directory to the Claude Enterprise Plugins API and returns a validation report.

```python
import anthropic

client = anthropic.Anthropic()

with open("marketplace.zip", "rb") as archive:
    report = client.organization.plugin_marketplaces.validate_archive(archive=archive)

print(report.valid, report.total_plugin_count)
```

`report.total_plugin_count` tells how many plugins `marketplace.json` declares and is `0` when the file could not be read. On the wire the request is `multipart/form-data` containing exactly one part, `archive`, which must be a file part with a file name. Any additional form field is refused.